Every morning, Ines pastes a block of export lines from a notes file into her terminal so that Claude Code will talk to her company's Google Cloud project. She also guesses at which models the project is allowed to call.

Claude Code's login wizard for Google Vertex AI, the label it uses for Google Cloud's Agent Platform, removes both chores on the Google managed service. She reaches it at the login prompt, or with `/login` if she is signed in, by selecting 3rd-party platform and then Google Vertex AI. After she supplies her credentials, project ID and region, the wizard verifies which Claude models her project can invoke. It lets her pin them, meaning fix which models Claude Code uses. It then saves the result to her user settings file, so she no longer needs to export environment variables herself.